**How do I lock our plugin marketplace to one version in Claude Desktop on 3P?**

Set a pin on the marketplace's configuration entry. A plugin marketplace is a `marketplace.json` catalog of Claude plugins, and the pin fixes the exact version that devices receive. The field depends on the source type. A git marketplace is pinned when `ref` holds a full 40-character commit SHA, and a `url` marketplace (one hosted over HTTPS) is pinned when `manifestSha256` holds the hex SHA-256 of `marketplace.json`.

```json
{
  "source": "github",
  "repo": "acme-corp/claude-plugins",
  "ref": "a1b2c3d4e5f6a7b8c9d0e1f2a3b4c5d6e7f8a9b0"
}
```

A branch or tag name in `ref` is not a pin. The git marketplace just tracks that branch or tag, and with no `ref` at all it tracks the default branch.